`Gethistorymeetingandwebinarlist` is the operation ID for `GET /report/history_meetings` in the Zoom Meetings API, and it gets the history meeting and webinar list. Another operation in the same Reports tag, `reportUpcomingEvents`, maps to `GET /report/upcoming_events` and gets the upcoming events report. The Meetings reference of the Zoom plugin for Claude, in the anthropics/knowledge-work-plugins repository, lists both relative to the base URL `https://api.zoom.us/v2`.

```text
GET /report/history_meetings  Gethistorymeetingandwebinarlist
GET /report/upcoming_events   reportUpcomingEvents
```